Suppose a question is meant to be searched across chat, email and a wiki, and email turns out to be unavailable. The prescribed handling is for Claude to leave email out, carry on with chat and the wiki, and note that a gap exists. The same three steps apply whichever connected tool is unavailable. They form the first fallback strategy in `search-strategy`, a skill of the enterprise-search plugin kept in the anthropics/knowledge-work-plugins GitHub repository.